**204 No Content when removing a Zoom meeting**

A status of 204 No Content is what signals a successful meeting deletion, as the partner-built Zoom plugin's meeting-lifecycle example describes it. The deletion itself is an HTTP DELETE against the meeting's URL, `https://api.zoom.us/v2/meetings/{meetingId}`, authorized with a Bearer token. With the sample meeting ID 93123456789 it looks like this:

```bash
curl -X DELETE "https://api.zoom.us/v2/meetings/93123456789" \
  -H "Authorization: Bearer ACCESS_TOKEN"
```

The Node.js counterpart returns `response.status === 204` to its caller, and it is named `deleteMeeting`.